When a caller registers an OpenTelemetry destination through the Claude API, or updates one later, the request can set which of the organization's workspaces that telemetry destination covers. Three variants are available for expressing this choice, and each name ends in `Params`:

```
TelemetryDestinationWorkspacesAllParams
TelemetryDestinationWorkspacesIncludeParams
TelemetryDestinationWorkspacesExcludeParams
```

Create and update requests share the same union of these variants, and its name is `TelemetryDestinationWorkspacesParams`.